A marketing coordinator at a software vendor hosts monthly online presentations on Zoom and would like the team's tracker updated each time someone signs up. The matching webhook event, a notification Zoom sends to a subscribed endpoint, is `webinar.registration_created`, which is triggered by a new registration.

The webhooks reference in the partner-built Zoom plugin, kept in Anthropic's knowledge-work-plugins repository, lists it as one of four webinar events. The other three follow the webinar itself: `webinar.created` when a webinar is scheduled, `webinar.started` when it begins and `webinar.ended` when it ends. These names carry the `webinar.` prefix and form a category apart from meeting events such as `meeting.started`. The coordinator's developer selects the webinar events in the Zoom Marketplace portal or lists them in the subscription's `events` array.